"Deploying AI from pilot to production," the guide that Anthropic wrote with Accenture and introduced on September 14, 2026, presents an oversight model with four tiers: automated, sampled, reviewed, and advisory. The model matches human review to the risk of each output. For every tier, the guide gives example tasks and a review cadence.